`instance_url` is a value that some token responses include, Salesforce's among them, and it changes where Claude Tag sends the access token for an `oauth2_jwt_bearer` credential (Claude Tag API, beta, Claude Enterprise only). When it is present, only that URL's host receives the token, so the host has to appear in the credential's `allowed_hosts`; otherwise none of Claude's requests get the token. The host of `token_endpoint` is a different case. It can be left out of `allowed_hosts`, since the token request comes from Claude Tag and not from Claude.